A print shop owner reads that a supplier's invoice was passed along somewhere, and her first thought is: passed where, and what am I supposed to do now? The inbox-manager skill in Anthropic's Small Business plugin addresses this in the "Handed off" part of its digest, the owner's short email summary. That part covers emails routed to another skill in the plugin.

Each line names the receiving skill and also what happens next: where the item now sits and what the owner says to pick it up. The skill's example:

```
→ ap-processor — bill staged there; say 'process my bills' to review
```

The reasoning the skill gives is that a handoff line the owner can't act on is a dead end.